A poll for an environment's work in Anthropic's TypeScript SDK does not always yield a `BetaSelfHostedWork` object, because null is part of the declared return type. Check for null before using the value. The request behind it is a GET to /v1/environments/{environment_id}/work/poll, and the beta method that sends it is `client.beta.environments.work.poll`.

```ts
const work = await client.beta.environments.work.poll(environmentID, { ...params });
if (work !== null) {
  // work is a BetaSelfHostedWork
}
```